# Tidying an address before judging it

A knitting-pattern finder lets Claude browse a few yarn shops. The developer's address check feeds raw text to a parser, having been tested only on tidy links that begin with `https://`.

A driver for the browser toolset class (beta, Python and TypeScript SDKs) receives allowed URLs as Claude wrote them, with or without a scheme. Anthropic's example URL check, which is not a production policy, normalizes before parsing. It looks for a scheme at the start with the case-insensitive pattern `[a-z][a-z0-9+.-]*:` and prepends `https://` when there is none. It also turns each `\` into `/`, since a browser reads a backslash as a slash in a web URL.

```typescript
const SCHEME_PREFIX = /^[a-z][a-z0-9+.-]*:/i;

const withScheme = SCHEME_PREFIX.test(url) ? url : `https://${url}`;
const parsed = URL.parse(withScheme.replaceAll("\\", "/"));
```

Python compiles the pattern with `re.IGNORECASE`, tests it with `.match(url)`, and parses `with_scheme.replace("\\", "/")` with `urlsplit`.